**One login for everything in Anthropic's Terraform provider, or does it depend on what I'm creating?**

It depends on the resource. On the Claude API, the `anthropics/anthropic` provider (in beta) works with two kinds of resource, and each kind needs its own sort of credential.

Organization resources, such as `anthropic_workspace`, `anthropic_service_account` and `anthropic_federation_rule`, need an organization-level credential. A login with the `org:admin` scope is one example.

Managed Agents resources, such as `anthropic_beta_agent`, `anthropic_beta_environment` and `anthropic_beta_vault`, need a credential that acts in a single workspace. A plain `ant auth login` with Anthropic's `ant` CLI gives you that.

So list the types in your configuration first, then pick the credential. If both kinds appear and the workspace already exists, use two provider blocks, one for each credential.